The earnings update report specified by the equity-research earnings command in Anthropic's anthropics/financial-services repository runs 8-12 pages and 3,000-5,000 words. Page 1 is a summary with the rating and price target. Pages 2-3 hold the detailed results analysis, pages 4-5 key metrics and guidance, pages 6-7 the updated investment thesis, and pages 8-10 valuation and estimates. A sources section with clickable hyperlinks comes after them.